The `"ask"` value of `evaluated_permission` puts a decision ahead of a custom tool call in Claude Managed Agents. The client sends `user.tool_confirmation` first, with `result` set to `"allow"` or `"deny"`. Running the tool and sending `user.custom_tool_result` follow only after an approval. `approvedByUser` and `callTool` in this TypeScript SDK branch are yours to write, and an unattended run should answer `deny`.

```typescript
case "ask": {
  const approved = await approvedByUser(event.name, event.input);
  await client.beta.sessions.events.send(session.id, {
    events: [{
      type: "user.tool_confirmation",
      tool_use_id: event.id,
      result: approved ? "allow" : "deny",
    }],
  });
  if (approved) {
    await client.beta.sessions.events.send(session.id, {
      events: [{
        type: "user.custom_tool_result",
        custom_tool_use_id: event.id,
        content: [{ type: "text", text: await callTool(event.name, event.input) }],
      }],
    });
  }
  break;
}
```